A confirmation step stands in front of destructive changes when nCino Mortgage is administered through Claude. The mechanism is a flag placed on destructive actions, which leads Claude to ask for confirmation ahead of running them. This behavior is claimed in the Claude marketplace listing for nCino Mortgage Admin MCP, which states: "Destructive actions are flagged so Claude prompts for confirmation before they run."